A concert ticketing startup's test script replies "allow" to every tool call that its seating-chart agent makes. Some replies succeed, and others come back as 400 errors.

The script is answering calls that never asked. In Claude Managed Agents (beta), each tool-use event carries `evaluated_permission`, the outcome of the permission check: `"allow"`, `"ask"`, or `"deny"`. The API accepts a `user.tool_confirmation` event only for a call whose outcome is `ask`, and rejects it with a 400 error otherwise. Already allowed calls fall under that rule, and so do calls that the server denied under the `auto` policy, where it evaluates each call itself. A client cannot override such a denial.

Filtering the parsed JSON events in Python removes the errors:

```python
waiting = [e["id"] for e in tool_use_events
           if e.get("evaluated_permission") == "ask"]
```

When a person should decide every call to a tool, configure `always_ask` on that tool.